A problem about covering points with lines has the same shape as one about covering lattice points with arithmetic progressions. Spotting that kind of kinship, a different problem sharing the unknown or the structure, is the first of six moves from Pólya's "How to Solve It". The remaining five are specializing, generalizing, dropping a condition, working backwards, and adding an auxiliary element (a new variable, a reflection, a well-chosen function). All six are listed as core moves in `solver_heuristics.md`, the reference file for solver subagents in Anthropic's math-olympiad plugin.